A config file in a bike-shop repair-quote service holds a number that someone must bump by hand each time the agent's pricing instructions are revised. Twice now it has been forgotten, and customers got quotes from stale instructions.

In Claude Managed Agents (beta), that number can be dropped. Agents are versioned resources, and a session, which is an agent instance within an environment, is created with the latest agent version when the agent ID is passed as a plain string. Creating the session requires two IDs: one for the agent and one for the environment, both created beforehand.

With the Python SDK:

```python
session = client.beta.sessions.create(
    agent=agent.id,
    environment_id=environment.id,
)
```

Because `agent` is a string here, each newly created quote session uses the newest version. The parameter is `Agent` in C# and Go. Passing an object instead of a string is how a session is pinned to one specific version.